The last step of the `expansion-update` skill, part of the employment-legal plugin in Anthropic's claude-for-legal repository, is to save the work. Claude is told to write the updated international expansion tracker and then confirm the result, reporting how many items were closed, how many remain open and which open item comes next. The confirmation reads:

```
Tracker updated — [N] items closed, [N] still open.
Next priority: [top open item].
```